**Q: Our keys live in AWS Secrets Manager. Do I have to paste them into a file for Claude Tag's self-hosted Agent Proxy?**

No. An entry in the proxy's secrets file names the place where the proxy reads the secret. That place can be a file, an environment variable, AWS Secrets Manager or Google Cloud Secret Manager, so your entry can point at the secret you already have.

Each entry also lists the hosts that the secret may be sent to. The self-hosted Agent Proxy reads the secret itself. To put an entry to use, refer to it by its id in a Claude Tag credential, which is called a secret reference.